The saas-msa-review skill in Anthropic's claude-for-legal repository starts from the view that SaaS agreements carry a risk profile distinct from one-time vendor contracts. It gives three reasons in one sentence: "The dollars compound over renewals, the data accumulates, and the switching cost grows every month." The skill, part of the commercial-legal plugin, reviews subscription agreements with that in mind.